**Replying without mentioning the bot**

Once the Claude Cookbook's Slack data analyst bot has started a Claude Managed Agents session for a thread, a plain human reply there becomes the next turn. Several messages are ignored: edits, deletes and other subtypes, posts carrying a `bot_id`, messages outside any thread, and replies in threads missing from the `thread_sessions` dictionary of known sessions. An accepted reply is passed to the bot's `continue_session` function on a background thread. This logic lives in `on_thread_reply`, the Python handler decorated with `@app.event("message")`, which begins by calling `ack()` and then applies these checks.

```python
ack()
thread_ts = event.get("thread_ts")
if event.get("subtype"):
    return
if not thread_ts or event.get("bot_id") or thread_ts not in thread_sessions:
    return
```